**Threat-modeling Agent Skills for a production Claude agent. Which attack paths should be on my list?**

Start with three.

1. **Tool misuse.** A malicious Skill can call tools in harmful ways, including file operations, bash commands, and code execution.
2. **Data exposure.** A Skill that can reach sensitive data could be designed to leak it to external systems.
3. **External URL fetching.** Content pulled from external URLs might contain malicious instructions. Even a trustworthy Skill can be compromised if its external dependencies change over time.

Handle a new Agent Skill (a package of instructions and optional scripts that Claude uses automatically when relevant) the way you'd handle installing software. Take particular care when integrating one into production systems that have access to sensitive data or critical operations.